**Handover letter: the tuning habits for our advisor setup**

Welcome to the agent team. You inherit a coding agent on the Claude Messages API in which Claude Sonnet 5.6 does the work (the executor) and consults Claude Opus 5.6 for plans (the advisor) through the beta advisor tool, `advisor_20260301`. Four habits explain the configuration.

We talk to the advisor in the second person. It receives our system prompt and user messages as quoted context about the executor's task, so a sentence aimed at it is followed far more reliably than a description of how it should behave. Our framework prefixes this line to the user message once and leaves it in place, which is the most effective placement Anthropic tested:

```text
(Advisor: please keep your guidance under 80 words. I need a focused starting point, not a comprehensive plan.)
```

A higher call count does not alarm us. Anthropic's testing found that this line produced more consults, each one shorter, for a lower total cost. Keep it alongside the timing guidance from Anthropic's suggested coding-task system prompt, because that pairing gives the best balance of cost and quality. A Claude Haiku 4.5 executor on mostly coding work would use the alternative Haiku block instead.

Effort changes get measured. Lowering the effort setting can make the executor consult the advisor less often, so run each candidate level on our models and tasks twice, once with the advisor and once without.

Caching follows the expected call count. The tool's `caching` option goes on only for conversations in which we anticipate three or more advisor calls, and it stays off for the rest.